The enhanced `for` statement, written `for (var event : stream)`, iterates directly over the object that `streamStreaming(session.id())` returns for a Claude Managed Agents session. This form has a version floor: it works on Anthropic Java SDK 3.3.0 and newer, and not on earlier releases. The call lives in the SDK's beta namespace, and each pass of the loop yields one session event.

```java
try (var stream = client.beta().sessions().events().streamStreaming(session.id())) {
    for (var event : stream) { // SDK 3.3.0+
        if (event.isSessionStatusTerminated()) break;
    }
}
```